**Q: Does `amount` in a cost row already account for our discounts and credits? I want the number to put on each department's internal bill.**

Discounts yes, credits no. In a Usage and Cost Analytics API cost report by claude.ai project and project tag (beta, Claude Enterprise), `amount` is the cost after discounts and before any credits. It's the field to use for charging departments, with the caveat that it might not match your invoice.

Convert the units before you bill anyone. `amount` and its sibling `list_amount` are decimal strings in cents, so divide by 100 to get dollars: a row with `"amount": "86400.000000"` represents $864.00 USD.